**Incident and check-in triggers in the weather-week log**

"incident opened", "INC-371 resolved" and "4h check-in" are posting triggers seen in the fictional weather-week example of anthropics/oncall-kit, an Anthropic repository on GitHub. The weather routine, which reports system health to the on-call channel, posts when INC-371 (card declines) is declared and again when it is resolved. The check-in covers a last post that has gone stale:

```
Fri 09:00  POSTED · trigger: "4h check-in" — last post would mislead a
           fresh reader (dominant cause changed)
```